**Q: At Capitec, the auditors still have to ask an engineer to dig out log files for them, right? Claude is only for the developers?**

No, that has changed. Anthropic's customer story on Capitec, the South African bank with over 26 million clients, says that auditors now query the bank's log systems through Claude themselves. They no longer wait for an engineer to find the file. Claude is not limited to developers at Capitec in other respects either: engineers work in Claude Code, while HR, marketing and the rest of head office moved to Claude Enterprise. Audits were among the tasks that Group CIO Andrew Baker named as having consumed most of the engineering team's time.